**Q: Link to a hands-on latency eval for an agent on the Claude API?**

The Claude Cookbook has one: https://platform.claude.com/cookbook/latency-optimization-latency-optimization

That address leads to the notebook titled "latency optimization on the Claude API." It is runnable, so you can follow it by executing it. The notebook builds a latency eval for a sample agent, where latency means the time the model takes to process a prompt and generate an output. From there it applies one technique at a time and checks that the agent's output quality stays above a threshold. If you would also like to measure your own application, run `/claude-api latency-optimize` in Claude Code, which measures where an app waits for the Claude API.